Staff at a furniture restoration workshop keep their Claude API key in a team vault. One developer's habit is to read it into a shell variable and pass it as an argument to `ant`, Anthropic's command-line tool, but v2.0.0 removed `--api-key` and `--auth-token`.

For a secret that another program prints, `ant` has `--api-key-stdin` for an API key and `--auth-token-stdin` for an authentication token. The secret manager's output is piped straight in, so the key is never a command-line value that shell history or a process listing could show:

```bash
op read op://vault/anthropic/api-key | ant --api-key-stdin models list
```

Both flags read all of standard input. That leaves nothing on standard input for a request body, so a command that uses either flag takes its request body from flags.